**The Valuation Block of a Comps Sheet in the comps-analysis Skill**

The comps-analysis skill, part of the market-researcher plugin in Anthropic's financial-services GitHub repository, teaches Claude to build a comparable company analysis ("comps"), a spreadsheet that benchmarks a company against its peers. An operating section with revenue, margins and EBITDA comes first, and a valuation section follows it.

Six core columns open the valuation section. Company lists the peers in the same order used in the operating section. Market Cap gives the current market valuation, and Enterprise Value (EV) is Market Cap ± Net Debt/Cash. Three multiples come next: EV/Revenue, which shows how much the market pays per dollar of sales; EV/EBITDA, how much it pays per dollar of earnings; and the P/E Ratio, price relative to net earnings.

The three core multiples are always included, while the two optional ones appear when data is available. LTM means last twelve months, and FCF is free cash flow.

```excel
// Core multiples - always include these
EV/Revenue: =[Enterprise Value]/[LTM Revenue]
EV/EBITDA: =[Enterprise Value]/[LTM EBITDA]
P/E Ratio: =[Market Cap]/[Net Income]

// Optional multiples - include if data available
FCF Yield: =[LTM FCF]/[Market Cap]
PEG Ratio: =[P/E]/[Growth Rate %]
```

A cross-reference rule, which the skill labels critical, governs the inputs to these formulas. Valuation multiples must point to the operating metrics section, and no raw figure is ever typed in twice. When revenue sits in cell C7, the EV/Revenue formula refers to C7.

Below the company rows, after one blank row, comes a statistics block built like the one in the operating section. It reports the Maximum, 75th percentile, Median, 25th percentile and Minimum for every metric. The skill forbids a "VALUATION STATISTICS" header row above it.